Claude Fable 5.1 shares most of its API surface with Claude Fable 5: always-on thinking, no prefill, no sampling parameters, the `refusal` stop reason, a 512-token cache minimum and the same tokenizer. Context is 1M by default and output tops out at 128K. Three things break. `tool_choice` of `any` or `tool` returns a 400. Among other models, only Claude Mythos 5.1, Claude Fable 5.2 and Claude Mythos 5.2 read its thinking blocks, and the rest drop them. Editing earlier turns invalidates thinking blocks.